**How to authenticate the bootstrap fetch with request headers in Claude Desktop on 3P**

On third-party (3P) deployments, Claude Desktop can fetch a per-user JSON configuration at launch from a bootstrap server, the HTTPS endpoint named in `bootstrapUrl`. Two keys, both available since version 1.32885.1, let that request carry credentials as HTTP headers.

1. Put fixed headers in `bootstrapHeaders`, an object that maps header names to values. The app sends them on every bootstrap config fetch and masks their values in diagnostics and telemetry. Use this key instead of writing `user:pass@` into the URL.
2. For headers that a program produces, set `bootstrapHeadersHelper` to the absolute path of an executable. The app runs it with no arguments, expects a JSON object such as `{"Authorization": "Bearer …"}`, and reuses the output for a few minutes. The output is merged over the static headers, and the helper wins when both name the same header.
3. Decide whether users sign in. With `bootstrapOidc` (the OpenID Connect identity provider settings) unset, the app accepts these headers as sufficient authentication and requires no per-user sign-in for the fetch. If a per-user sign-in also runs, its token takes priority for the `Authorization` header.
4. Deliver both keys through an MDM profile or the local configuration file. They are MDM only, as is `trustBootstrapDelivery`: Claude Desktop ignores them in the bootstrap server's response, and the Enterprise Admin Console does not offer them.

The settings, written as JSON with example values:

```json
{
  "bootstrapUrl": "https://config.example.com/claude",
  "bootstrapHeaders": { "X-Team": "engineering" },
  "bootstrapHeadersHelper": "/usr/local/bin/bootstrap-headers"
}
```

Each fetch here sends `X-Team` along with whatever headers the script prints.